"How do I phrase the rule about who gets turned away?" asks a physician writing his first drug trial protocol. The NIH-FDA Phase 2/3 clinical trial protocol template, which ships with the clinical-trial-protocol skill in Anthropic's anthropics/healthcare repository, handles this in Section 5.2 Exclusion Criteria. It defines exclusion criteria as characteristics that make an individual ineligible for study participation. The protocol should do two things in order. First, it states that all individuals meeting any of the exclusion criteria at baseline will be excluded from study participation. Then it lists each criterion. The template's customizable example opens with "An individual who meets any of the following criteria will be excluded from participation in this study:" and follows with a numbered list. Meeting a single criterion is enough for exclusion.